Halfway through a long agent run, Lucía has to close her laptop and catch a train. She worries that stopping now will throw away the afternoon's work.

The Autonomous Coding Agent Demo in Anthropic's claude-quickstarts repository is built to be paused. Each session runs with a fresh context window, and progress is persisted through `feature_list.json`, the list of test cases, and through git commits. Left alone, the agent auto-continues between sessions after a 3-second delay.

To stop, Lucía presses `Ctrl+C`, which pauses the agent. To resume later, she runs the same command she started with, for example:

```bash
python autonomous_agent_demo.py --project-dir ./my_project
```

In sessions 2 and later, the demo's Coding Agent picks up where the previous session left off and keeps implementing features one by one.